**System prompt edits with Claude Opus 5.6**

The system prompt of a Claude Opus 5.6 application should be changed only for new conversations. Editing it partway through an existing conversation can fail the Claude API's prefix check, and the request then returns a 400 error. For a conversation already under way, leave the system prompt as it is and add the extra instructions in a new message.